Copying a bucket policy out of a downloaded CloudFormation file, a developer at an elevator maintenance firm pastes it into her deployment script with the `${…}` markers still in place. One of them stands for a "partition", and she isn't sure what belongs there.

She is creating customer-owned storage for Enterprise Frontier Safeguards (EFS), which is in beta and stores a workspace's Sealed Safety Data in an Amazon S3 bucket in her company's account. With your own tooling, the template from the Claude Console's **Connect storage** dialog is the model to build from, and its `${…}` placeholders must be replaced with your own values. The partition's value is `aws`.

Placeholders are the part she fills in. Every setting otherwise comes over from the template, since **Test setup** checks parts of her setup against it.